**Admin API resources and credentials in the SDKs and `ant` CLI**

The Admin API support added to the Claude SDKs (under `client.beta.organization`) and the `ant` CLI on August 26, 2026 covered organization info, members, invites, workspaces and workspace members, API keys, rate limits, service accounts, workload identity federation issuers and rules, and customer-managed encryption keys. Two environment variables supplied credentials:

| Variable | Credential |
|---|---|
| `ANTHROPIC_API_KEY` | Admin API key |
| `ANTHROPIC_AUTH_TOKEN` | `org:admin` OAuth token |